One memorable element, with everything near it kept quiet and disciplined, is the balance Claude is asked to strike when it designs an interface. Decoration that does nothing for the client's brief is supposed to be removed. This instruction, summed up as "Spend your boldness in one place," comes from the restraint and self-critique guidance in Anthropic's frontend-design skill, published in the claude-plugins-official GitHub repository.